**Can a customer bring a bucket but no encryption key?**

Yes. Example Co can hold its own Amazon S3 or Google Cloud Storage bucket under Enterprise Frontier Safeguards (EFS), a beta feature, while the Claude Platform company serving it never sends key instructions or registers a key. Should Example Co want a key of its own, two limits apply. It is a second key, not the one used for the bucket, and data written before it takes effect isn't covered. This extra item is the customer's key, and both steps that set it up are optional.